Editing an organization environment on a Team or Enterprise plan happens under Admin settings → Cloud environments, because opening one from the Code tab shows only a read-only summary. An admin who has a personal environment can share it with the organization, and the picker separates environments into Personal and Organization sections. These changes came to Claude Code on the web with version 2.1.277.